The stable prefix is the unchanging front portion of a Claude API request that prompt caching reuses. Anything that varies per request, a timestamp or a queue position for example, must not sit ahead of it, or every request becomes a full cache write. Anthropic tested this with a 25-token status line. At the front of the system prompt, it made each request write the whole conversation. At the end of the newest user turn, it left the cache read intact.